**We set `blockReadsOutsideWorkingDirectories` and listed `~` as an allowed folder. Are home directories hidden from shell commands now?**

No. An allowed root that is or contains the home directory, such as `~` or `/Users`, leaves home readable. List folders below the home directory in `allowedWorkspaceFolders` instead.

With roots set that way, and the sandbox from `allowedWorkspaceFolders` or `allowedEgressHosts` running in the Claude Desktop Code session, the key hides the user's home directory from shell commands. It also hides similar locations, including other users' home folders and mounted volumes. A sandboxed command can't read a hidden location even if the user approves the command. The block needs Claude Desktop 1.46388.1 or later and Claude Code v2.1.257 or later.